Async tools add an exception to refusal reporting in Claude Managed Agents. A refusal, meaning a safety classifier's decline, ends the turn and is reported by the `session.status_idle` event. When the session uses async tools, idle events that arrive afterward can repeat that refusal, so a second report is not necessarily a second refusal. The detailed rules are documented under Script and thread rules for async tools.